Two engineers at a logistics company edited the same dispatch agent one afternoon. The second save silently replaced the first one's prompt, and they began announcing edits in a chat channel to avoid collisions.

Claude Managed Agents has a guard for this in its beta Update Agent endpoint, `POST /v1/agents/{agent_id}`. The optional `version` body parameter prevents concurrent overwrites. Each engineer takes the agent's current version from a create or retrieve response and sends it along with the change:

```json
{
  "description": "updated",
  "version": 1
}
```

If the number does not match the server's current version, the request fails, so the conflict becomes visible. The value is an int32 and must be at least 1 when specified. A request without `version` is applied unconditionally, which is how the second save went through.